**Q: New to Claude in Slack. It finished a draft and I want changes. Do I reply under it or post a fresh message in the channel?**

Reply in the same thread. In Claude Tag, each thread runs its own session, and that session carries the whole conversation into every reply. When you follow up where the work began, Claude already has the context: your original request, its draft and what has been said since.

Keep all follow-ups on one task together this way. The rule changes when the task changes. A new task belongs in a new thread, because a thread that accumulates many tasks eventually grows past what one session can hold.